**Before I connect our monitoring stack: what level of access does Anthropic's On-Call Kit expect to production systems?**

Read-only. The Access posture section of the kit's `STACK.md` template (repository anthropics/oncall-kit) opens with "All bindings are read-only, always." A binding here is the link between a capability, such as `logs` or `code`, and the tool that supplies it. The template adds that the kit does not support write credentials to monitored systems. Only one outbound action may be attached to a binding: sending a page through the `pager` capability. The template allows a single exception to the read-only posture, the alert-editor extension, which is opt-in and applies only if `ONCALL.md` records it.